An operations dashboard for a parcel-tracking reply assistant counts failures by cause. A developer wants separate charts for "customer has no credit" and "customer hit a limit," and searches the 402 responses on customer-paid calls for something to split on.

The response doesn't carry that distinction. These calls use Linked billing, a beta feature of Claude Platform OAuth that charges a customer's own Claude organization. The Claude API can refuse one with a 402, documented as `linked_organization_spend_limit_reached`, when nothing on the billed organization's account can pay for it. A spend limit can be behind the same refusal, and the response won't say which of the two applies. The dashboard should use a single category despite the error's name, and any message to the customer should mention both possibilities: eligible credit, and the app's spend cap or the organization's monthly spend limit.